Kenji runs operations for a property-management firm. His agent attaches inspection reports to a web portal, but the browser runs on a different machine from the one holding the reports and cannot read its disk. He asks how the files can be named in the upload call at all.

The `file_upload` action in the Claude Messages API browser toolset offers two ways to point at files. The `paths` field holds file paths on the browser executor's filesystem. The `document_ids` field holds references to files the harness has staged, and it exists for deployments where the browser executor cannot read the caller's filesystem.

Kenji's setup is the second case, so his harness stages the reports and the call lists them in `document_ids`. Each field is an optional array of strings with at least 1 item, and at least one of the two must be present.